**Does running in auto mode change which model Claude Code falls back to when Bedrock makes mine unavailable?**

It narrows the choice. When Amazon Bedrock rejects a session's model as unavailable to your account, Claude Code normally switches the session to another model so you can carry on. In auto mode, Claude Code only switches to a model that auto mode supports on Amazon Bedrock.

That matters for failures: without a fallback model chain, one of the cases where the request fails is that none of the models Claude Code tries is available. Should the request fail for that reason, open `/model`, highlight a model your account can use, and press `s`.